**Helping Claude find the right file**

A name like `form_validation_rules.md` indicates what a file holds, whereas `doc2.md` reveals nothing. Likewise, `reference/finance.md` places content by domain, which `docs/file1.md` fails to do. Paths should be written with forward slashes, as in `reference/guide.md`, and never with backslashes. Sending real requests then confirms whether Claude can find its way around. These habits apply to Agent Skills, the instruction-and-resource bundles whose directory Claude explores the way it would a filesystem.